**Mixed-up customers and self-paid requests**

Pairing customer A's access token with customer B's user profile fails in Claude Platform linked billing (beta), and so does using any customer's token for a request that your organization means to pay for with `bill_to: "self"`. Correct the first by naming only customer A's profile, and the second by switching to your operator service account. The Claude API signals both as `400 invalid_request_error`, carrying no error code.